**Q: Admin here. Do our org's server-managed settings cover Claude Code sessions running in the cloud, or only people's desktops?**

They cover cloud sessions too. When a Claude Code cloud session starts, it fetches your organization's server-managed settings from Anthropic's servers, so nothing has to be committed to a repository or copied from a user's machine for them to apply.

Two cases are excluded. Claude Tag sessions don't get them, and neither do sessions on a self-hosted runner that uses Amazon Bedrock or Google Cloud's Agent Platform. Keep these settings distinct from the ones you deploy to devices through MDM or managed settings files, which don't reach the cloud environment.